`PreToolUse` appears under the `hooks` key, which holds pre/post tool execution hooks, in the inline settings example of the Claude Code Base Action README (`anthropics/claude-code-base-action`). Its value is an array. The example's one entry has a `matcher`, set to `"Bash"`, and a nested array that is also called `hooks`. The object in that inner array has `"type": "command"` and a `command` string:

```json
"hooks": {
  "PreToolUse": [{
    "matcher": "Bash",
    "hooks": [{
      "type": "command",
      "command": "echo Running bash command..."
    }]
  }]
}
```